`ZoomVideoSDKRawDataMemoryModeHeap` is the memory mode that the partner-built Zoom plugin's Video SDK for Linux guide says to always use for raw data. It is assigned to three fields of `ZoomVideoSDKInitParams`, the structure passed at initialization, covering video, share and audio raw data respectively.

```cpp
init_params.videoRawDataMemoryMode = ZoomVideoSDKRawDataMemoryModeHeap;
init_params.shareRawDataMemoryMode = ZoomVideoSDKRawDataMemoryModeHeap;
init_params.audioRawDataMemoryMode = ZoomVideoSDKRawDataMemoryModeHeap;
```